Archived agents are left out by default when the public beta Anthropic Terraform provider lists agents through `anthropic_beta_bedrock_agents`. Someone who expects an archived agent to appear and does not find it needs to turn on one Boolean switch, which is false unless set otherwise. The switch is the data source's `include_archived` argument, shown here at its default value:

```hcl
data "anthropic_beta_bedrock_agents" "current" {
  include_archived = false
}
```